On a meme-sharing site, some posts pair an ordinary photo with an ordinary caption, and only the combination is hateful. The site runs one tool for pictures and another for words. Each tool passes its half, and the post stays up until users report it.

Claude can help here because it is multimodal, meaning that it works with more than one type of media. It can analyze and interpret content across both text and images. That makes it a versatile content moderation tool for environments where different media types have to be evaluated together, as a caption and its photo do.

The developer starts by gathering examples of posts that should be flagged and posts that should be allowed. Photo-and-caption pairs that slipped past the two separate tools belong in that set as edge cases. Reviewing the examples yields the list of moderation categories, such as "Hate", that Claude will apply.